Keeping bulky tool results out of Claude's context window, by letting Claude's own code filter them in a container first, depends on which API the application uses. Only the Messages API is listed for this capability, given a supported model and the code execution tool at `code_execution_20260120` or later. An application built on Managed Agents does not get it. The capability is called programmatic tool calling, so a design that relies on it belongs on the Messages API.